The `credentials` argument of the Python SDK's `Anthropic` client is where explicit Workload Identity Federation settings go. It receives a `WorkloadIdentityCredentials` object holding an `identity_token_provider` (here a file containing the identity provider's JWT) plus the rule, organization, service account and workspace IDs. After construction, Claude API calls look ordinary and involve no API key.

```python
from anthropic import Anthropic, WorkloadIdentityCredentials, IdentityTokenFile

client = Anthropic(
    credentials=WorkloadIdentityCredentials(
        identity_token_provider=IdentityTokenFile(
            "/var/run/secrets/anthropic.com/token"
        ),
        federation_rule_id="fdrl_...",
        organization_id="00000000-0000-0000-0000-000000000000",
        service_account_id="svac_...",
        workspace_id="wrkspc_...",
    ),
)

message = client.messages.create(
    model="claude-opus-5-6",
    max_tokens=1024,
    messages=[{"role": "user", "content": "Hello, Claude"}],
)
```